**Creating the app is also agreeing to terms**

Letting customers fund their Claude API usage from their own Claude organization starts with an OAuth app for your product, because Linked billing (beta) works through Claude Platform OAuth. Creating that app is the step at which you take on the agreement describing how linked customers get charged. Read it beforehand at https://www.anthropic.com/legal/linked-billing-terms, where it's published as the Linked Billing Beta Terms.